**Q: Surely Claude Desktop still prompts before merging a pull request, even when a task is in Auto mode?**

Versions before 19.39161.0 do ask before each call in Auto mode. In Claude Desktop 19.39161.1 or later on third-party (3P) deployments, when a task runs in Auto mode, the safety classifier decides whether each call to a built-in write tool goes ahead, and the user sees no prompt. That includes irreversible GitHub actions such as merging a pull request, calls from the task's subagents, and a scheduled task's run in the Claude tab.

Some prompts remain, including GitHub tools in a Code session when no `toolPolicy` entry covers them. An administrator can require a prompt on every call by setting the tool to `"ask"` in `toolPolicy`.